The owner of a small bakery asks Claude, working with the QuickDesign skill, to put her holiday designs on Facebook. She worries that a typo could start spending money overnight before she has looked at anything.

That cannot happen through `quickdesign meta publish`. The command creates the campaign, the ad set and every ad with status=PAUSED on Meta. Nothing delivers and no budget is spent until she activates the campaign herself in Meta Ads Manager.

The QuickDesign skill tells Claude to always say this to the user after publishing, for two reasons. It reassures her that no money has gone out, and it points to a required manual step, since the ads will not run until she switches the campaign on. Once the publish job is done, she opens Meta Ads Manager and activates the campaign when she is ready.